`scripts/screen.js` runs the deterministic floor of the fraud-detection skill in Anthropic's Claude for Healthcare plugin on its own. It takes three arguments: the path to `corpus.duckdb`, the reference version such as `2026q3`, and the line of business such as `medicaid`.

```bash
node scripts/screen.js "$CLAUDE_HEALTHCARE_DATA/fraud-detection/data-cache/corpus.duckdb" 2026q3 medicaid
```

The result is `referrals.json` in the run directory, at `$CLAUDE_HEALTHCARE_DATA/fraud-detection/out/run-*/referrals.json`.